**Q: I already added a domain to `sandbox.network.allowedDomains` in Claude Code, so I figured I was done. The request still fails, and Claude says the proxy's reason is `host is on the deny list`. How do I clear that?**

Allowing the host was the right first step, but this reason from the sandbox network proxy means a deny entry has to come out. There are two places to look. Remove the host from the `sandbox.network.deniedDomains` list, or remove the `WebFetch(domain:...)` deny rule for that host.

If your organization requires Bash sandboxing, save sandbox fixes in `~/.claude/settings.json`, because Claude Code can ignore changes in a project's `.claude` settings files. A setting that managed settings lock has to be changed by an admin.